**Claude Code managed settings for host-wide alert hooks**

Claude Code managed settings on an SSH host (`/etc/claude-code/managed-settings.json` on Linux) are where alert hooks go when they should cover every user of Claude Desktop remote sessions on that host. Hooks are commands that the Claude Code engine runs there. By default, these settings replace the policy that Claude Desktop supplies, even if they hold only hooks. With `parentSettingsBehavior` set to `"merge"`, Claude Desktop's policy still applies, layered under the host's own policy.